WideSearch, GDPval and SWE-bench Pro were created outside Anthropic, by Wong et al., OpenAI and Scale AI respectively. The results reported for them in the Claude Platform guide "Optimizing for cost and intelligence" come from Anthropic's internal runs. That is the default for every benchmark the guide cites, and the exception is any reference that states a different origin for its measurements.